Agent-side writes are versioned in Claude Managed Agents memory stores (public beta) just as host-side API calls are. A store attached to a session through `resources[]` is mounted into the container as a directory, and the agent changes it with ordinary file tools. A write to that mount produces a memory version, an immutable `memver_...` snapshot, whose `operation` is `"modified"`. The history therefore shows the agent's edits next to the changes that your application made through the API.